**Q: Based on older models, I treat subagents as something to use sparingly. Same approach for Claude Fable 5?**

Change it: with Claude Fable 5, use subagents frequently. A subagent is a helper agent that the main agent hands a subtask to, and Claude Fable 5 sends them out in parallel more readily than prior models did.

Pair that with explicit guidance about when delegating makes sense. This example prompt does so briefly:

```text
Delegate independent subtasks to subagents and keep working while they run. Intervene if a subagent goes off track or is missing relevant context.
```

It identifies independent subtasks as the work to hand off, tells Claude Fable 5 to carry on in the meantime, and gives two reasons to step in: a subagent drifting off course or lacking context it needs.